# Code review: a tracing transport in an upgrade to `anthropic` Python SDK 1.x

A pull request moved a service to version 1.x of the `anthropic` Python SDK, whose HTTP layer is `httpx2`, the maintained fork of `httpx`. The service wraps its traffic in a custom transport, the object that an HTTP client uses to send requests. The submitted code, with the forwarding logic omitted, was:

```python
import httpx
import httpx2
from anthropic import Anthropic

class TracingTransport(httpx.BaseTransport):
    def __init__(self):
        self._inner = httpx.HTTPTransport()
    ...

client = Anthropic(http_client=httpx2.Client(transport=TracingTransport()))
```

**Comment 1.** The outer client is correct. Had it remained an `httpx.Client`, the `Anthropic(...)` call would have raised `TypeError` during construction.

**Comment 2.** The middleware was missed. `TracingTransport` still subclasses the old base class and delegates to an old `httpx.HTTPTransport()`, so the SDK receives old `httpx.Response` objects. Both lines should move:

```python
class TracingTransport(httpx2.BaseTransport):
    def __init__(self):
        self._inner = httpx2.HTTPTransport()
    ...
```

**Comment 3.** Please search the rest of the service for other middleware on the SDK's client. Any `httpx.Auth` flow needs re-basing onto `httpx2`, and so do the type annotations on `event_hooks` callables.

**Comment 4.** The same rule covers configuration and test objects passed to the SDK. `Timeout`, `Limits`, `AsyncHTTPTransport`, `MockTransport`, and an `AsyncClient` supplied as `http_client=` all have to be taken from `httpx2`.